**Checking my understanding of Claude Tag domains: allowing a host by name doesn't let POST through by default, and a block isn't necessarily final?**

Both points are correct. In the beta Claude Tag API, a Bundle Domain allows or blocks requests in the sessions that can use a Bundle. Allowing a named host covers only `GET`, `HEAD` and `OPTIONS` by default. It also stops other methods that only the environment allowed, so a `POST` to that host permitted solely by the environment stops once the named host is allowed with the defaults.

Blocks depend on where Bundles are attached. Bundles attach to Slack channels or Slack workspaces, and a Bundle attached closer to the channel can override a block.